**Sending the issuer from an MCP authorization server**

An authorization server that supports Model Context Protocol (MCP) scenarios should identify itself in its authorization responses, including error responses, by adding an `iss` parameter in the form RFC 9207 defines. SEP-2468 (2026-03-25, Final) sets this at the SHOULD level. Once a server sends `iss`, advertising that behavior becomes a MUST, and the server does so by putting this setting in its authorization server metadata:

```
authorization_response_iss_parameter_supported: true
```